Clear the shell before sending a bearer-token request to Claude on Amazon Bedrock (`bedrock-runtime`). An `ant` profile from `--profile` or `ANTHROPIC_PROFILE`, Workload Identity Federation variables, other cloud platforms' settings, `ANTHROPIC_API_KEY` and `ANTHROPIC_AUTH_TOKEN` all outrank the region and can redirect the call. Running `ant auth status` with the same region setting should show the `Bedrock` row as `(active)`. After meeting the data retention requirement of Claude Opus 5.6, a Covered Model, send the request with `ant messages create`:

```bash
AWS_BEARER_TOKEN_BEDROCK="your-bearer-token" \
  ANTHROPIC_BEDROCK_REGION=us-west-2 \
  ant messages create \
    --model us.anthropic.claude-opus-5-6 \
    --max-tokens 1024 \
    --message '{role: user, content: "Tell me a fact about otters."}'
```